Tomasz has just joined a logistics company whose Go service talks to Claude. His editor's autocomplete offers hundreds of type names, and he wants a rule for finding those that belong to the agent code he inherited.

That code uses the Anthropic Go SDK (anthropic-sdk-go) and its beta namespace `client.Beta.Bedrock`, which groups the `Agents`, `Sessions` and `MemoryStores` resources. Two prefixes narrow his search. Params types, the values passed into a method, begin with `anthropic.BetaBedrock`, as in `anthropic.BetaBedrockSessionNewParams`. Most response types begin with `anthropic.BetaManagedAgentsBedrock`, as in `anthropic.BetaManagedAgentsBedrockSession`.

The second rule has exceptions. Deleting a session returns `anthropic.BetaManagedAgentsDeletedSession`, deleting a memory store returns `anthropic.BetaManagedAgentsDeletedMemoryStore`, and sending session events returns `anthropic.BetaManagedAgentsSendBedrockSessionEvents`. The stream element types start with `anthropic.BetaManagedAgentsStreamBedrock`.